Afraid of applying a switch twice, a developer at a theater ticketing company made the promotion script stop at the first server error. Nobody then knows which build of the box-office plugin the staff have.

A served-version change in the Claude Enterprise Plugins API (`POST /v1/organizations/plugins/{plugin_id}`) is safe to repeat. Retry any `5xx` with backoff, up to a limit that you choose. A `503` is usually temporary, for instance when a scan result is unavailable. If it persists, choose another version or contact support.

An error does not prove that nothing happened, because the served version might have changed. Before giving up, fetch the plugin with `GET /v1/organizations/plugins/{plugin_id}` (scope `read:plugins`), which returns one plugin. In Python:

```python
client = anthropic.Anthropic()

plugin = client.organization.plugins.retrieve("plugin_01Hq3vX8kZcN2mB7pR4tY9wL")
print(f"served_version_id: {plugin.served_version_id}")
```

Compare that value with the version that the script meant to serve.